**Can someone show me what Claude actually asks for in a tool call?**

*I understand the theory, sort of, but I'd love a concrete case. If a user asks for the time in a certain format, what comes back?*

The Claude Academy course on Claude with Google Cloud's Vertex AI has this exact case. The user message is "What is the exact time, formatted as HH:MM:SS?", and the request offers one tool, described by the JSON schema `get_current_datetime_schema`. In that example Claude returns a ToolUse block, which is the piece of the assistant message that tells your code what to run. It names the function `get_current_datetime` and sets the input `date_format` to `"%H:%M:%S"`. A text block sits beside it in the same assistant message.